Writing an internal reference sheet, a technical writer has sorted the tools that link Claude to her company's asset graph into groups: queries, alerts, rules, dashboards and integrations. Three entries fit none of those headings, and she needs their exact names for a final row.

The tools belong to the JupiterOne connector for Claude, which lets users work in natural language with JupiterOne's queryable graph of cloud resources, identities, devices, vulnerabilities and their relationships. Besides its query, alert, rule, dashboard and integration tools, the connector includes these three:

```
list-accounts
test-connection
get-raw-data-download-url
```

The Claude marketplace listing gives them by name among the connector's tools, so she copies the spellings exactly, in lowercase with hyphens. Under the row she adds the condition that the listing sets for all of the connector's actions: each runs with the user's existing JupiterOne user permissions.